A receiver ID of 0 stands for everyone when building a chat message with Zoom's Windows Meeting SDK, according to the chat example in the partner-built Zoom plugin from anthropics/knowledge-work-plugins. To reach all participants, the example does not rely on that value alone: it also sets the message type on the same `IChatMsgInfoBuilder`. The two calls used together are `builder->SetReceiver(0)` and `builder->SetMessageType(SDKChatMessageType_To_All)`.

```cpp
IChatMsgInfoBuilder* builder = g_chatController->GetChatMessageBuilder();
builder->SetReceiver(0);  // 0 = everyone
builder->SetMessageType(SDKChatMessageType_To_All);
```